If a Code session in Claude Desktop on 3P shows no widget from a server that Claude Code connected itself, several limits can explain it. The version must be 19.9903.0 or later, and the session must run on the device or in WSL rather than on an SSH host. An organization managed from the Enterprise Admin Console gets no such widgets if it is HIPAA-ready. When `disableNonessentialServices` is `true`, the plain tool result is displayed instead. Where the widget, called an MCP App, does appear, its frame is served by the app and not from `*.claudemcpcontent.com`.